**Q: I belong to several organizations in Pipe17. How does sign-in work with the Claude connector, and whose permissions apply?**

A: You sign in to the Pipe17 connector with your own Pipe17 account, and according to its Claude marketplace listing that account reaches every organization you belong to. As for visibility, Claude acts as your Pipe17 user and sees only what you can see. If a record is hidden from your user in Pipe17, it is hidden from Claude as well. One more control sits at the organization level: admins can turn off MCP (Model Context Protocol) access for an organization in Pipe17.